# The `["*"]` value of `match.hosts`

`["*"]` is the `match.hosts` value that allows every host in a Bundle Domain, the network rule that the beta Claude API's Create Bundle Domain endpoint adds to a Claude Tag Bundle. Two restrictions apply to it. The `*` entry cannot appear in a rule whose `action` is `{"type": "block"}`, and it cannot be listed together with other hosts.

```json
{
  "action": {"type": "allow"},
  "match": {"hosts": ["*"]}
}
```